**Q: Sketching the architecture for Linked billing on the Claude API. What are my options for putting a request on a customer's bill?**

You have two, and both trace back to the app's operator service account, the only account allowed to bill linked customers in this beta feature:

* **Its own credential:** the operator service account authenticates as itself and names the customer's user profile.
* **The customer's OAuth access token:** your back end sends the token that the customer's connection gave you.

A customer's token counts as the operator service account, with two limits. It can bill only the customer it belongs to, and it expires within 1 hour.